On her first day with a new laptop, Priya, a freelance front-end developer, is rebuilding her setup. She wants go-to-definition, find references and error checking for her JavaScript projects in Claude Code, and she needs to know what to install on the machine. She manages packages with npm.

The README for typescript-lsp, the TypeScript/JavaScript language server plugin for Claude Code in Anthropic's `claude-plugins-official` repository, says to install the TypeScript language server globally via npm:

```bash
npm install -g typescript-language-server typescript
```

The `-g` flag makes the installation global. The command names two packages, `typescript-language-server` and `typescript`, and installs both in one step. Priya should type both names as shown, because the README's command includes the pair.